While debugging a form-filling agent, Aiko notices that the saved conversation shows click targets the model never sent. Her driver had been adjusting each target object directly before clicking.

In a browser toolset driver (`browser_toolset_20260801`, beta, Anthropic TypeScript SDK), nested input values such as `input.target` are shared with the message history. Editing one in place rewrites the history. She must replace the value, building a new one and leaving the original untouched:

```ts
const target = structuredClone(input.target); // adjust the copy only
```

Her driver also deep-merges `input` into a defaults object. A recursive merge must skip the keys `__proto__`, `constructor` and `prototype`, because they arrive just as the model sent them:

```ts
for (const key of Object.keys(source)) {
  if (['__proto__', 'constructor', 'prototype'].includes(key)) continue;
  // merge source[key] into the defaults
}
```